`service_tier` defaults to `"auto"` on the Claude Messages API, so an organization with an existing Priority Tier commitment (no longer sold) has its requests use that prioritized capacity whenever it is available. Passing `"standard_only"` opts a single request out and limits it to standard capacity. Service tiers are legacy. In the Python SDK:

```python
client = anthropic.Anthropic()

message = client.messages.create(
    model="claude-sonnet-4-6",
    max_tokens=1024,
    messages=[{"role": "user", "content": "Suggest a name for a bakery."}],
    service_tier="standard_only",
)
print(message.usage.service_tier)
```